One Linux server runs everything at a twelve-person architecture studio, and its only developer assumes he must build a Kubernetes cluster before colleagues can use the project catalog's tools from claude.ai.

He doesn't need the cluster. The tunnel stack, the software an organization installs for MCP tunnels in Claude Enterprise, can be deployed in two ways:

- **Helm**, which deploys it on Kubernetes.
- **Docker Compose**, which deploys it on a Linux host.

Docker Compose fits the machine he already has, while a team that runs Kubernetes would pick Helm. Whichever route is taken, the setup includes a test tool call, so he follows the Docker Compose setup through that call.

Two conditions apply. The organization needs access to MCP tunnels, which is requested from the Anthropic account team, and research preview access doesn't carry over. He also checks the release's signatures before installing, because Docker doesn't check them.